Claude Tag, Claude's presence in a team's Slack channels, carries out its tasks in an ephemeral cloud sandbox. The work does not run on the local machine of the person who asked. After working through a task, Claude posts the result back into the Slack conversation. In a channel, everyone can then see that result, use it, and build on it.